**Q: I inherited a service whose requests end with a half-written assistant message that Claude is meant to finish. What's that called, and is it safe on Claude Opus 5.6?**

The technique is called prefill: the request supplies the opening of the assistant's reply and the model continues from it. Don't assume it will work on Claude Opus 5.6. Prefill is one of the settings that can make a request to `claude-opus-5-6` fail with a 400 error.

Before pointing the service at this model, find every call that ends with that partial assistant message and compare it against "Request requirements" in the Claude Opus 5.6 migration guide (https://platform.claude.com/docs/en/models/opus-5-6/migration-guide#request-requirements). While you're in the code, look for forced tool use and sampling parameters, which can produce the same status code.